The progress spinner in a wine-list builder for restaurants keeps turning after an error toast appears. The spinner follows the agent session's status, and the developer is about to report the status as a platform bug.

The behavior is expected. The app uses Claude Managed Agents (beta, header `managed-agents-2026-04-01`) with async tools, and the toast came from a `session.error` event on the session's stream. Many errors stop the agent but leave its scripts open. While scripts are open, the session stays `running`, even though an error has been reported.

To end the open scripts, interrupt the agent with a `user.interrupt` event. The app shouldn't read `session.error` as proof that the scripts have ended, nor `running` as proof that the agent is still working. A cancel button beside the toast could send the interrupt, in its own request.